Reusing one session's paging token to read a second session does not work for local sessions (those run on users' machines) in the Claude Platform Compliance API. Flipping the sort direction between two pages fails in the same way. In both cases the response is HTTP 400, type `invalid_request_error`, reading `The page parameter is not a valid cursor for this request.` The cause is a binding on `GET /v1/compliance/apps/sessions/local/{session_id}/messages`: a `page` cursor belongs to the session and the `order` value under which it was issued.